**Q: In what order should a bash hook check things when it loads a Claude Code plugin's settings, and what if the user never created the file?**

The plugin-settings skill in Anthropic's plugin-dev toolkit uses two early exits. The hook sets the state file path and runs `exit 0` at once if the file is absent, because the plugin is then not configured. Next it parses the YAML frontmatter and runs `exit 0` again if `enabled` is not `"true"`. Only after both checks does it use other settings, such as `strict_mode`, in its logic.

```bash
STATE_FILE=".claude/my-plugin.local.md"

if [[ ! -f "$STATE_FILE" ]]; then
  exit 0  # Plugin not configured, skip
fi

FRONTMATTER=$(sed -n '/^---$/,/^---$/{ /^---$/d; p; }' "$STATE_FILE")
ENABLED=$(echo "$FRONTMATTER" | grep '^enabled:' | sed 's/enabled: *//' | sed 's/^"\(.*\)"$/\1/')

if [[ "$ENABLED" != "true" ]]; then
  exit 0  # Disabled
fi
```

The skill's complete working example is `examples/read-settings-hook.sh`.